A travel-booking assistant built on Claude Managed Agents has a gateway that logs request headers and an application that logs parsed request bodies. When a notification from Anthropic misbehaves, the developer matches the two logs by eye, using arrival times.

An exact join key is already present in both. Each Managed Agents webhook delivery carries a `webhook-id` header, and its value is the same as the top-level `id` of the JSON payload, an event ID such as `whe_9d5c1f7e...`. The gateway can log the header, the application can log the body field, and the rows match on that value. In the Python SDK, the field is `event.id` on the object that `client.beta.webhooks.unwrap()` returns after it verifies the signature.

This is the top-level `id`, not the deprecated `data.id` nested below it. Because the value is per event, retries of one event produce several gateway rows with the same ID.